Covering a whole GitHub organization with Code Review does not require picking each repository individually. A single option applies reviews to all of the organization's repositories, and any repository added afterwards is included too. The Claude Code 2.1.304 release, dated October 19, 2026, introduced this option, and it is found in the Code Review admin settings.